The GitBook plugin in the Claude Marketplace bundles one connector and seven skills. The connector, named Gitbook, connects to mcp.gitbook.com. The seven skills are build-integration, configure-site, cr-create, cr-review, document-code-change, write-docs and write-openapi. Together they make up what the plugin's listing shows under "What's included."